A chief technology officer is asked for a multi-year AI plan, yet she knows that the model she picks today may be retired by its vendor. She looks at how Atlassian handles the problem.

According to Anthropic's Atlassian case study, each Atlassian team that builds a new capability writes its own evaluations, benchmarks models on quality and cost, and deploys whichever performs best. When vendors retire models, Atlassian swaps in newer ones without re-architecting. Sherif Mansour, Atlassian's Head of AI, said that "a long-term roadmap in the world of AI is probably no more than three months these days." In his view, what matters most for all organizations is having teams empowered with a set of tools to respond to change quickly.